**"RAG pipeline with LlamaIndex" (Claude Cookbook)**

"RAG pipeline with LlamaIndex" is a Python notebook in the Claude Cookbook, written by Ravi Theja (@ravi03071991) and published on March 1, 2024. It demonstrates how to build a basic retrieval-augmented generation (RAG) pipeline with the LlamaIndex library, using Claude Opus 5.5 as the language model. The pipeline serves two purposes: retrieving material from documents and answering questions about them. Its scope is deliberately basic, going from model setup to one test query over a sample essay.